**Design note: labelling unset values in an agent settings viewer**

Our viewer renders agent objects returned by Claude Managed Agents (`POST /v1/agents`, a beta endpoint that needs `anthropic-beta: managed-agents-2026-04-01`). The first draft printed "none" for every null or missing value. For several tool fields that label says the opposite of the truth, because an unset value there grants permission.

The `web_fetch` config, found under `configs` in the `agent_toolset_20260401` entry, has a `url_sources` object with three members. Each one governs a different origin of URLs that the tool may fetch.

| Member | What it governs | Label when null |
|---|---|---|
| `user_input` | Whether URLs in the text of user messages may be fetched | "Allowed" |
| `client_tool_results` | Which custom tools' results supply fetchable URLs | "All custom tools" |
| `server_tool_results` | Which of the `web_search` and `web_fetch` results supply fetchable URLs | "Both tools" |

If `url_sources` is itself null, the viewer shows "All sources".

Custom tools, the `tools` entries with `type: "custom"`, need similar care. Their `permission_policy` is optional, and the response can omit it when nobody set one. The viewer displays `always_allow` for such a tool, since that is the meaning of an absent policy.

The page header shows `version` and `updated_at` so that a reader can tell which state of the agent is on screen. `version` is an int32 that starts at 1 and increments on modification, and `updated_at` is parsed as an RFC 3339 timestamp.